To state where a company stands in its market, investment banking materials can name a rank with "#X player in [specific segment]", an offering with "Leading provider of [specific offering]", or a distinguishing trait with "Differentiated positioning through [specific attribute]". These are the market-position templates preferred by the IB Terminology Reference, which ships with the ib-check-deck skill in the pitch-agent plugin of anthropics/financial-services.